**`src/entrypoints/run.ts` in Claude Code Action**

`src/entrypoints/run.ts` is the single entrypoint of Claude Code Action (anthropics/claude-code-action), and it orchestrates the whole run. It begins with prepare, which covers auth, permissions, the trigger check, and branch and comment creation. It then installs the Claude Code CLI and executes Claude through functions from the `base-action/` directory, which it imports directly instead of launching as a subprocess. Cleanup comes last, when it updates the tracking comment and writes the step summary.